**Prompt caching when thinking is active**

Prompt caching in the Claude API bills earlier turns of a conversation at the cache read rate, and that includes Claude's thinking, the reasoning it does before answering. The two features interact, since certain changes invalidate the cache while thinking is in use. Keeping the thinking settings the same lets the cache keep matching. Thinking block clearing, which removes blocks from earlier turns, makes the cache miss from the first cleared block, and Claude also loses that reasoning. The price of a cache read differs by model.